`sandbox.idleTimeout` is a setting of the `cma-sandboxes` Helm chart for Claude Managed Agents (beta) that controls how long a session can be idle before its pod stops. The default is 30 minutes. Stopping the pod doesn't remove the session's `/workspace` volume, which stays until the session ends, and the next message starts a pod on that same volume. The chart routes every message in a session to that session's sandbox.